The `.data` attribute on the result of `client.files.list()` contains only the first page of files from the Claude Files API. In the Anthropic Python SDK (0.124.0 or later, no beta header), reading it skips anything on later pages, so use it only when one page is what you want. Iterating the result itself covers all pages. Note that the Files API is not offered on Amazon Bedrock or Google Vertex AI.

```python
import anthropic

client = anthropic.Anthropic()

first_page = client.files.list().data  # first page only
```